**The `<organization ID>/<user profile ID>/` folder prefix**

`<organization ID>/<user profile ID>/` is the prefix for folders in a customer's own Google Cloud Storage bucket with Enterprise Frontier Safeguards (EFS) on Claude Platform. It replaces the shorter `<organization ID>/` that other EFS instructions show. The longer prefix covers three things: the access that the customer grants reviewers, `safeguards-data/slab/`, and `review-responses/`. The last of these is where Anthropic reads the customer's responses to Safety Cases.